**Q: I've restricted plenty of Claude Tag connectors through Assign access, but this one won't budge. Its credential lives in our "Support tools" bundle with Jira and a couple of others. What's blocking it?**

The bundle is. When a bundle holds a connector's credential along with other access, such as other connectors, **Assign access** on the connector's page can't add that credential to a place or take it off one. Your credential shares its bundle with Jira and the rest, so that limit applies.

You can confirm which bundle holds it in the **Access from** table, where the **Set by** column names the bundle and doesn't read **Here**. The places a bundle covers are listed under its **Where it applies**. Selecting the bundle in a row's **Access** picker attaches the whole bundle at that workspace or channel, with everything else it holds.